The checklist for a new client of a meeting-notes app is almost complete. The client, an architecture practice, has its own Amazon Bedrock project, the project is linked to the client's user profile, and a bucket and key are saved on it. The developer wonders whether saving storage was enough or whether a switch remains to be flipped.

One does remain. Enterprise Frontier Safeguards (EFS), which keeps retained prompts and responses in storage that the customer controls, is turned on project by project through an enrollment command. The platform, meaning the company that serves Claude to its own end customers, runs it with the program identifier `anthropic-efs` and the end customer's project ID:

```bash
aws bedrock put-trusted-access-program-project-enrollment \
  --program-identifier anthropic-efs \
  --project-identifier "$PROJECT_ID" \
  --opt-in enabled \
  --region us-east-1
```

The `--opt-in enabled` flag is what enrolls the project.